When the hardest long-running coding or agentic jobs on Claude Fable 5.2 measurably improve with more effort than the default `high`, the level to move them to is `xhigh`. A different need is finding out the most that the model can do, or running an unusual task where neither time nor token use is a concern. Those situations are the ones to save the top effort level for, which on Claude Fable 5.2 is `max`.